**Stacked slash-skill invocations**

A stacked slash-skill invocation is a Claude Code prompt that begins with several skill commands in a row, followed by the request. Claude Code 2.1.199 (July 2, 2026) changed these invocations to load all of the leading skills, up to 5, where earlier versions loaded only the first. In this example, both skills were loaded from that version on:

```
/skill-a /skill-b do XYZ
```